# How to Take Part in the MCP Progressive Disclosure Working Group

The Progressive Disclosure Working Group (WG) explores how Model Context Protocol (MCP) primitives, meaning Tools, Resources, Prompts and Tasks, might be organized so that long flat lists cause less trouble for servers and clients. These steps get a newcomer involved.

1. **Find the next meeting.** The schedule is published at `https://meet.modelcontextprotocol.io/tag/progressive-disclosure-wg`. Anyone may attend.
2. **Know what the meeting covers.** The group holds one discussion meeting each week, devoted to requirements alignment, approach review and experimental findings. Its duration is still to be determined, so there is no fixed length to plan around yet.
3. **Join the chat.** On the MCP Contributors Discord, the channel is `#progressive-disclosure-wg`. For extended discussion, the group prefers GitHub Discussions on its repository over prolonged Discord threads.
4. **Read the repository.** The group's incubation space is `modelcontextprotocol/progressive-disclosure-wg` on GitHub. Notes from the synchronous calls are uploaded to GitHub Discussions for future reference.
5. **Look at the active work.** Requirements alignment is the agenda item marked In Progress. All facilitators champion it, and its purpose is to review approaches and identify common requirements and gaps.
6. **Expect the agenda to move.** The list of work items is not exhaustive and will evolve as the group identifies new areas of interest, so a topic's absence from it today does not settle whether the group will take it up.